**Q: I'm an admin for our Claude for Government tenant. Can I export everyone's conversations from the old web app in one go, instead of chasing people one by one?**

No. Administrators have no way to export users' conversations from Claude for Government Web, the retired web app. Each user brings over their own conversations by signing in with their work account and running the Claude for Government Web import. You can cut down on the chasing, though: turn on the **Show the Claude for Government Web import banner** switch on the **Config** page to remind users to run it. Since the import depends on the person's own sign-in, have people complete it before they leave your agency.